A bookkeeper who built a small web tool for her clients wants a short video that shows what it does. She has no editing experience, and she wants spoken narration, on-screen text that follows the speech, and a look that matches her business.

Video Creation Skills, a plugin listed in the Claude plugin marketplace on claude.com, addresses this need. Its listing describes the output as "branded, narrated videos made by Claude," so Claude produces the video for her. The videos come with word-synced captions, meaning on-screen text that is timed to the spoken words. That covers her three wishes: branding for the look, narration for the voice, and word-synced captions for the text. She can find the plugin at https://claude.com/marketplace/plugins/video-creation-skills.